**Our frontend team wants the JSON from Claude grouped into sub-objects instead of one long list of keys. How do I model that in Java?**

Use composition: give the outer class fields whose types are other classes. With structured outputs, the Claude Java SDK derives the JSON schema from your class, and composition produces nested JSON output.

```java
static class A { public String a; }
static class B { public String b; }

static class Composed {
    public A composedA;
    public B composedB;
}
```

A schema derived from `Composed` gives output shaped like this:

```json
{
  "composedA": { "a": "hello" },
  "composedB": { "b": "world" }
}
```

The field names `composedA` and `composedB` become the top-level keys, and the properties of `A` and `B` sit one level down. Inheritance wouldn't suit your frontend team's request, because extending a class produces flat output.